**Q: I work on troubled real estate. I think the Yardi Matrix plugin for Claude has tools for distress, risk scoring and loan maturities. Have I got that right?**

You have. The tool list for the Yardi Matrix plugin in the Claude marketplace includes one tool named for each of those subjects:

```
find_distressed_assets
calculate_risk_scores
loan_maturity_analysis
```

The listing's description covers related ground: it says Yardi Matrix can search properties by risk profile and can surface distressed assets and acquisition opportunities. Other tools in the same list also name distress or loans, including `Role_1_Distressed_Asset`, `Role_1_GSE_Loan_Watch` and `Role_1_Maturing_Loans_Next_2yr`. How risk scores are calculated is not explained in the listing.